Narrowing an agent list by creation time in the Anthropic Terraform provider (public beta) takes a lower bound, an upper bound, or both, each written as a string. Neither bound excludes its edge: a creation time equal to the bound counts as a match. On the `anthropic_beta_bedrock_agents` data source, the lower bound ("at or after") is `created_at_gte` and the upper bound ("at or before") is `created_at_lte`.

```
created_at_gte (String)   at or after this time (inclusive)
created_at_lte (String)   at or before this time (inclusive)
```